**Q: I assumed payroll and time entry would sit in the finance skill of the NetSuite SuiteSkills plugin. Is that where they are?**

They are listed under a different skill, `netsuite-suiteskills-workforce`. In the NetSuite SuiteSkills plugin in the Claude marketplace, that skill is used for Workforce tasks, and its description names five: Payroll Clarity Readiness, Absence Management Advisor, Benefits Portfolio Monitor, Time Approval Review and Time Entry Creation. The description also carries an instruction for Claude: "Select the matching runbook." The finance skill, `netsuite-suiteskills-finance`, is the one for Finance and Accounting work such as Expense Close Assistant and Financial Statement Review.